**Our startup check asserts that `plugin_errors` is empty. It passed for months and began failing right after an SDK upgrade, with no config changes. There's also a new line in our output. What's going on?**

Both symptoms match Claude Agent SDK for TypeScript 0.3.341. That release changed `plugin_errors` in the init message to also list managed plugins that are missing because they, or their marketplace, weren't installed. A check on that field can therefore newly fail.

The same release added a line on stderr when a marketplace or plugin from managed settings can't be installed. Apps that merge stderr into stdout will see that line in their output. Read the entries in `plugin_errors` to see which managed plugins are listed as missing.